**How a new `model` or `environment_id` shows up in the Activity Feed**

Changing a Slack channel's `model` in Claude Tag records `ccr_agent_updated`, but `updated_fields` won't say `model`. The feed labels settings with names of its own, so the entry reads `default_model`. Likewise, an edit to `environment_id` is listed as `default_environment_id`, and an edit to `enabled` is listed as `slackbot_version`. An edit to `guest_policy` needs no translation. Workspaces follow the same mapping. Access to the Claude Tag API, currently in beta, is for Claude Enterprise organizations only.